An account executive finds that timing matters more than volume. Messages land better when a company has just raised money or a contact has just started a new role, and he wants to spot those moments.

RocketReach's connector for Claude supports prospecting on signals, which are events or indications that a company or person may be worth approaching now. It names four kinds: companies hiring for specific roles, company news such as funding, people who recently changed jobs or were promoted, and buyer intent. The funding news and the job changes he cares about are both covered. One condition applies to the fourth kind: the depth of buyer intent data depends on the user's plan, so he should check his plan before building a routine around intent.